**Where the live editing pane works**

Claude's live editing pane, which shows a Google Docs, Sheets, or Slides file beside the chat while Claude edits it, works in two setups. One is Claude on the web in Chrome. The other is Claude Desktop with the built-in browser turned on. In any other case, the user selects "Open in Google" on the file card.